At tax time, a Daffy member can get a fund statement exported as CSV from within Claude. The same member can look back over what they contributed to their Daffy donor-advised fund, the single account that holds their giving, and can call up past donations for a given year or a given charity. All of this falls under "See your giving history", one of the capabilities listed for the Daffy MCP plugin in the Claude marketplace.